Two controls can share the rating `passed` for different reasons in a Security posture response from the Compliance API on Claude Platform. In the example response, `sso_enabled` is "On" as recommended. Meanwhile `directory_sync_enabled` is "Off" against a desired "On" and passes with an attestation whose `state` is `in_force`. Code that reads `rating` alone sees no difference. The reason for each result is in `status`, which is `passed` for the first control and `failed_check_accepted_risk` for the second.